**"Different permission model" in the Claude Agent SDK**

"Different permission model" applies to a Claude Agent SDK agent that runs autonomously without a human approving each step, or that operates on a narrow set of resources. Claude Code's system prompt, available in the SDK as the `claude_code` preset, assumes a human is in the loop with access to a full toolset. An agent that breaks either assumption calls for a custom system prompt, in which the developer supplies the tool guidance and safety instructions that remain necessary.